**We earned high rate limits on the Claude API over the years. Those follow us to Claude Platform on AWS, correct?**

Don't plan on it. Signing up for Claude Platform on AWS creates a new, independent Anthropic organization, and new organizations are placed on the Start tier, the rate-limit tier they begin with. Look up the new organization's limits and compare them with your real load before any production traffic moves. If they fall short, request higher limits in the Claude Console; rate limits and quotas on this platform are managed by Anthropic. Since the old and new organizations can serve traffic in parallel, your existing organization can keep carrying production while you sort out the limits on the new one.